The Default-FAIL contract is one of three quality-loop primitives in anthropics/cwc-long-running-agents. Under it, every criterion begins as `false`, and the agent can't mark one passing without opening evidence first. Two scripts implement it for Claude Code: `hooks/track-read.sh` and `hooks/verify-gate.sh`. Enforcement comes from a hook, so the rule does not rest on convention. For projects on the Agent SDK, the equivalent is a `PreToolUse` callback.